A moving company's quote assistant checks truck availability through a function on the company's own server, and it also looks up parking permit rules online. Its loop treats every unfinished reply identically, so some conversations stall.

On the Messages API, a turn that uses Claude's web search tool can need a follow-up request for two different reasons, shown in `stop_reason`.

With `"pause_turn"`, the API paused a long-running search turn. The app sends the paused assistant message back unchanged in a new request. If the request enables Resumable Messages (beta), the continuation uses the response's resumption token.

With `"tool_use"`, Claude called web search and a client tool (one the app runs itself, like the truck check) in the same group of parallel calls. The search has not run yet. The app returns the client tool's results, and the API performs the search in that next request.